`/pr-review-toolkit:review-pr`, the review command of the PR Review Toolkit plugin, accepts seven review aspects, each naming a kind of review to run:

- `comments`: comment accuracy and maintainability
- `tests`: test coverage quality and completeness
- `errors`: silent failures in error handling
- `types`: type design and invariants, if new types were added
- `code`: general review against project guidelines
- `simplify`: simplifying code for clarity and maintainability
- `all`: all applicable reviews

When no argument is given, the command defaults to `all`.